**Troubleshooting the `enforcement_status[]` filter on List User Profiles**

On the Claude API, the beta endpoint `GET /v1/user_profiles` takes an optional query parameter, `enforcement_status[]`, that narrows the listing to profiles whose `enforcement_status` matches. The four accepted values are `unrestricted`, `pending`, `restricted` and `banned`. Three outcomes and one usage question come up with this filter.

**The request fails with `invalid_request_error`.** Look at the beta header on the request. The filter is rejected under the `user-profiles-2026-09-04` beta header and under earlier ones, so a request that combines such a header with `enforcement_status[]` will not go through.

**The request fails with `overloaded_error`.** A filtered listing fails this way when the enforcement actions of a profile cannot be read for the moment. It is a different condition from the header rejection above.

**A page is short or empty, although matching profiles should exist.** This is expected behavior. The service examines a bounded number of profiles per request, so a filtered page can contain fewer profiles than `limit` allows, or none at all, and still include a `next_page` cursor. Follow the cursor. The listing is complete only when `next_page` is null.

**Two statuses are needed in one listing.** Repeat the parameter once per value, and the result includes profiles that match any of them:

```bash
curl -g "https://api.anthropic.com/v1/user_profiles?enforcement_status[]=restricted&enforcement_status[]=banned" \
    -H 'anthropic-version: 2026-10-21' \
    -H "Authorization: Bearer $ANTHROPIC_API_KEY"
```

The `-g` flag stops curl from treating the square brackets as a URL pattern.